**Restarting Managed Agents work that stopped at its budget**

When spending halts a Claude Managed Agents session (beta), sending a `user.message` or any other event will not get the agent moving again. The fix is on the budget itself: remove it, or set it higher than the consumed list cost, and the paused work picks up on its own. You can recognize this situation from the `session.status_idle` event, which reports `budget_reached` in `stop_reason.type` once the tracked list cost has hit the budget.